**When dependent tool calls from Claude end up incomplete, is there one way to report it or several? I'm writing the error handler for a Messages API app on `claude-opus-5-6`.**

Two situations arise, and both get a `tool_result` with `is_error: true`.

First, you ran the batch one call at a time, a call failed, and you skipped the rest. Each skipped call gets a brief explanation:

```json
{
  "type": "tool_result",
  "tool_use_id": "toolu_02",
  "is_error": true,
  "content": "Not executed: the preceding write_file call failed."
}
```

Second, you ran the batch in parallel and a call failed because its prerequisite hadn't completed. Put the natural error message, the one the tool produced, in the result. Claude reissues that call on the next turn.

In both cases, every `tool_use` block gets one result, matched by `tool_use_id`, all in the next user message.